# Comparison: ordinary allowed hosts versus Go's module services

In Claude Managed Agents (beta), a cloud sandbox with `limited` networking treats Go's module services differently from other hosts it can reach.

| Question | Ordinary allowed host | Go's services and sites (`proxy.golang.org`, `goproxy.io`, `go.dev`) |
| --- | --- | --- |
| Which requests pass? | Any, including `git push` and package publishing | Only some `GET` and `HEAD` requests |
| Effect of an `allowed_hosts` entry | Opens the host | The restriction stays |

For ordinary hosts, access is decided by host and never by operation, and a command can use any credential it supplies. A prompt injection in untrusted input, such as repository files, web content or third-party tool output, could use that path to copy files out.

Go's services also distinguish between modules. `proxy.golang.org` (the module proxy) and `sum.golang.org` (the checksum service) fully serve most modules from well-known public hosts like `github.com`, `golang.org` and `k8s.io`. Anthropic maintains that list, and `allowed_hosts` has no influence on it. Any other module, even one pulled in as a dependency, is handled more narrowly. The proxy hands back only versions it has cached, and the checksum service answers 404, so Go cannot record the module in `go.sum`. A version already present in `go.sum` skips the lookup.

The workaround depends on the cache. With a cached version from `go.example.com`, only the checksum step fails, and `go env -w GONOSUMDB=go.example.com` is sufficient. Without one, add the host to `allowed_hosts`, along with any separate host storing the code, and have the agent run `go env -w GOPRIVATE=go.example.com` before fetching. Either setting drops verification against `sum.golang.org`, which limits them to trusted hosts.